**Reaching a WSL session through the normal folder picker**

Picking a distribution from a menu is not the only way to get a Claude Code Desktop session running inside WSL 2 on Windows. A user can also browse to the project with the ordinary folder picker, and Desktop will reopen that folder within the distribution that holds it. This happens when the selected folder has a path of the form `\\wsl.localhost\...`.